**`SessionStatusIdle` and `SessionStatusTerminated` (Managed Agents, Rust)**

`SessionStatusIdle` and `SessionStatusTerminated` are the events that end a Rust stream loop for a Claude Managed Agents session (beta). They are handled differently. `SessionStatusTerminated` always ends the loop. `SessionStatusIdle` ends it only after a check: if `idle.stop_reason.kind()` is `"requires_action"`, the loop keeps reading, and for any other kind it breaks.

```rust
use anthropic::types::beta::sessions::events::BetaManagedAgentsStreamSessionEvents as Event;

while let Some(event) = stream.try_next().await? {
    match event {
        Event::SessionStatusIdle(idle) => {
            if idle.stop_reason.kind() != "requires_action" {
                println!("Stopped: {}", idle.stop_reason.kind());
                break;
            }
        }
        Event::SessionStatusTerminated(_) => break,
        _ => {}
    }
}
```